**`APIStatusError` (Ruby) and `APIStatusException` (PHP) as chain endings**

`Anthropic::Errors::APIStatusError` is the status base class that ends a Claude API error chain in the Ruby SDK, after the clauses for 404 and 429. PHP's counterpart is `APIStatusException`, caught after `NotFoundException` and `RateLimitException`; those PHP classes live in `Anthropic\Core\Exceptions`. The Ruby clauses appear in this order:

```ruby
begin
  # Claude API call
rescue Anthropic::Errors::NotFoundError
  # 404
rescue Anthropic::Errors::RateLimitError
  # 429
rescue Anthropic::Errors::APIStatusError
  # other status errors
end
```